A consortium data manager maintains a spreadsheet that lists what sits in each Synapse project, and he updates it by opening folders one at a time. It is always a little out of date.

The Synapse.org connector lets him ask Claude instead. Authorized users can see the hierarchy of folders, files, tables and datasets within projects, which helps them organize and monitor data assets. With the connector set up in Claude, a prompt such as "Explain the files and folders in the public AACR Project GENIE project" asks for a project's layout. Another example is "Give me a quick overview of the data assets in the SEA-AD challenge project with agentic track (syn66496696)?" Each project's access controls govern what he can reach.